Someone at a classroom-worksheet generator keeps a calendar reminder to reread Anthropic's model pages and retype the numbers into a shared wiki. The backend team then copies those numbers into validation code that checks whether a teacher's upload and requested output will fit.

The Models API removes the manual step. It lets software query the limits and capabilities of Claude Opus 5.5 programmatically, so the backend can look them up for `claude-opus-5-5` instead of trusting a hand-copied table.

For reference, the published limits for Claude Opus 5.5 are a 1M-token context window and 128K tokens of maximum output on the synchronous Messages API, with text and images as input and text as output. Asking the Models API is especially useful here because Claude Opus 5.5 is a legacy model and the team may migrate to Claude Opus 5.6.